The API listener of a self-hosted Claude Managed Agents server is the single address and port where API requests arrive. It is on by default at `127.0.0.1:8400`, an address that other machines cannot reach, and the `server.addr` setting moves it to a different address and port. Two further listeners exist, and the server opens neither unless you turn it on. One is the Prometheus metrics endpoint. The other serves the egress gateway, an optional proxy between your sandboxes and the internet.